`stream: true` is the option that makes the beta tool runner of the Claude API TypeScript SDK stream its output. The runner is then read with two nested loops. Each pass of the outer loop is one tool runner iteration, meaning one message, and the inner loop goes through the stream events of that iteration.

```typescript
// client is new Anthropic(); getWeather is a tool built with betaZodTool
const runner = client.beta.messages.toolRunner({
  model: "claude-opus-5-6",
  max_tokens: 64000,
  tools: [getWeather],
  messages: [{ role: "user", content: "What's the weather in Oslo?" }],
  stream: true,
});

for await (const messageStream of runner) {
  for await (const event of messageStream) {
    console.log(event.type);
  }
}
```